**Can I ask the MCP Registry for only the servers that changed after a certain date? And what date format does it want?**

Yes. The MCP Registry's `GET /v0.1/servers` endpoint, which lists servers, accepts an `updated_since` query parameter and returns the servers that have been updated since that timestamp. The value uses the RFC 3339 date-time format.

This request fetches servers updated since 2025-10-23:

```bash
curl "https://registry.modelcontextprotocol.io/v0.1/servers?updated_since=2025-10-23T00:00:00.000Z"
```

The results are paginated, so follow each `nextCursor` while keeping the timestamp unchanged. They also include deleted servers. The API is unauthenticated and read-only, and the MCP Registry is in preview, which means breaking changes or data resets may occur before general availability.